To begin building agents on Claude Managed Agents, a developer can open the latest version of Claude Code and prompt Claude with one line:

```
start onboarding for managed agents in Claude API
```

Managed Agents product manager Jess Yan gives this route in "Product development in the agentic era." It relies on a skill that comes built into Claude Code, named claude-api.